Looking up an employee, changing an employee's data, managing a group or inviting someone to join a Windmill workspace can all be requested in a Claude conversation. These four actions make up the people data feature of a Claude marketplace connector for the Windmill performance review platform. That connector is listed under the name Windmill HR.